**Running order of "Claude for Nonprofits: Moving Your Workflow Beyond Chat"**

This Anthropic webinar, available on demand, was presented as a live and hands-on session about the steps a nonprofit team can take after chat: Projects, Skills and Connectors. In its examples a Project holds context, a Skill codifies a prompt and a Connector pulls in data from its source. The session was planned in four stages, built on real nonprofit workflows.

1. **Grant writing, four ways.** The main demonstration takes one grant writing input and runs it through Chat, a Project, a Skill and a Connector. After each run the session pauses to name what changed, so that the same workflow can be compared across all four steps.

2. **Donor data analysis, more quickly.** A second workflow follows the same pattern at higher speed. Its purpose is to prove that the pattern transfers beyond grant writing.

3. **The attendee's own Claude.** The hands-on part comes at the finish. Attendees open their own Claude and paste in a prompt that the webinar provides. This copy-paste prompt looks at the attendee's own Claude usage and tells them which workflow to move past chat first.

4. **Open floor.** After the exercise, the session opens the floor.

The first two stages use workflows chosen for the demonstration, while the third turns to the work that each attendee already does in Claude. Melissa Heinz of Beneficial Deployments at Anthropic is the featured speaker.